curl can fetch a Claude Enterprise chat file from the Compliance API with a Compliance Access Key and an ID from a message's `files` array:

```bash
curl --fail-with-body -sS \
  "https://api.anthropic.com/v1/compliance/apps/chats/files/claude_file_01UaT9wBcDfGhJkLmNpQrSv7/content" \
  -H "x-api-key: $ANTHROPIC_COMPLIANCE_ACCESS_KEY" \
  -H "anthropic-version: 2026-10-21" \
  --output "dashboard_mockup_v1.pdf"
```

The command names the saved file itself with `--output`. The response gives the name only in the `filename*` form of `Content-Disposition`, which curl's `-J` (`--remote-header-name`) option does not read.